AI agent tool calls, background jobs and queue workers are examples of non-HTTP code paths, and the Arcjet plugin in the Claude marketplace has a skill dedicated to putting Arcjet Guard protection on them. That dedicated skill is `add-guard-protection`. It is deprecated, however, and users of the plugin are directed to the `arcjet` skill, which replaces it.